A head of operations notices that his data scientists spend their weeks pulling routine numbers and never reach the forecasting work he hired them for. He asks whether any company has handed most of those requests to an AI model, and how well it went.

Anthropic reported figures for itself in its June 3, 2026 article "How Anthropic enables self-service data analytics with Claude". At that time, it said, 95% of its business analytics queries were automated via Claude, with about 95% accuracy in aggregate. The first number is the share of queries automated; the second is an approximate accuracy rate across them as a whole. Anthropic described this work as often rote and repetitive, and said that giving it to Claude let its data science team focus on more strategic work such as causal modeling, forecasting and machine learning.